**A control that only reports a value**

Some security controls describe a setting without judging it, like this abridged entry from the Claude Compliance API Security posture endpoint:

```json
{
  "id": "allowed_invite_domains",
  "status": "descriptive",
  "rating": "descriptive",
  "current_value": "example.com",
  "attestation": null
}
```

Such a control is information-only, and any attestation on it stays out of the response. Two other situations share the same rating. When the control is irrelevant to the organization, `status` is `not_applicable`. When its own setting, or a setting that determines whether it applies, was unreadable, `status` is `not_evaluated`.